Mechanism, the last of three adoption gates in an eval-driven search for a cheaper Claude app configuration, checks how a saving was produced. The cause predicted for the change has to appear in the measurements, so a smaller bill with nothing else behind it does not pass. When cost falls but through some route other than the predicted one, the result is classed as an unexplained confound. Such a win will not survive contact with production, and the candidate is rejected.